**Q: I've always used timestamps like "1759178010641129" as the version when downloading skill content from the Claude API. A colleague says it should be a version ID. Who's right?**

Each of you is right under a different condition. On the beta endpoint `GET /v1/skills/{skill_id}/versions/{version}/content`, which downloads a skill version as a zip archive, the `version` path parameter is the skill version's ID. The exception covers requests that carry the `skills-2025-10-02` beta header: those address a version by its Unix epoch timestamp, such as "1759178010641129".

Check which headers your request sends. With `skills-2025-10-02` present, put the timestamp in the path. Without that beta header, use the version ID.